**A colleague mentioned Anthropic's Code with Claude event in Tokyo, and I pictured a single day with several talks happening at once. Is that how it was laid out? And was any of it in Japanese?**

Yes on both counts. The Code with Claude Tokyo agenda set out a one-day program that opened with check-in and breakfast at 08:00 and closed with an evening reception at 18:00–20:00. Sessions ran in parallel in three formats: on a main stage, on a breakout stage and in workshops. At 10:30, for example, "What's new in Claude Code" was listed on the main stage, "Memory and dreaming for self-learning agents" on the breakout stage, and "Picking the right model" as a workshop. Many sessions were marked as presented in Japanese.